The list of layers in Claude Design's properties panel can be worked by keyboard. Up arrow and Down arrow move between rows. Right arrow expands a row and then moves inside it, while Left arrow collapses it and then moves out. Return (Enter on Windows) or Space selects that layer on the canvas, and Return again on a text layer edits it. Warning: in this list, Delete, Backspace, and Cmd+X (Ctrl+X on Windows) act on whatever is selected on the canvas, which might not be the row you moved to. Press Return on the row first.